**Reference: The 24 Tools of the Kuliko AI Plugin for Claude**

Kuliko AI, listed in the Claude marketplace as "Your Learning Companion," is a partner plugin that links a Kuliko study library to Claude. It converts notes, PDFs, slides and documents into flashcards, quizzes, summaries and mind maps. The marketplace listing names 24 tools in alphabetical order. They are grouped below by the topics that their names indicate.

**Subjects and documents (6 tools)**
- `create_subject`
- `list_subjects`
- `create_text_document`
- `get_document`
- `get_document_text`
- `list_documents`

**Generating, listing and saving study material (5 tools)**
- `generate_learning_resources`
- `list_learning_resources`
- `save_flashcards`
- `save_notes`
- `save_html_artifact`

**Quizzes, review and subscription (6 tools)**
- `get_quiz_questions`
- `get_quiz_results`
- `get_quiz_status`
- `list_quiz_attempts`
- `get_flashcard_due_counts`
- `get_subscription`

**Sharing (7 tools)**
- `create_share_group`
- `get_share_group`
- `list_share_groups`
- `add_share_group_member`
- `remove_share_group_member`
- `list_outgoing_shares`
- `revoke_share`

Sharing is the largest group. Five of its seven names concern share groups and their members, and the other two, `list_outgoing_shares` and `revoke_share`, concern shares themselves.

The leading verb of each name offers a second way to remember the set. Eight tools start with `get_` and six start with `list_`. Three start with `create_` (for subjects, text documents and share groups), and three start with `save_` (for flashcards, notes and HTML artifacts). The verbs `generate_`, `add_`, `remove_` and `revoke_` each appear once.